An irrigation advisor for farms is never supposed to alter a conversation's past. Its developer, tired of one noisy incident, considers permanently silencing the "bound to a different conversation" errors on Claude Fable 5.2.

The setting in question is `thinking.block_binding.prefix_mismatch_behavior`. It decides what happens when the prefix check finds thinking blocks sent back after a change to `system`, `tools`, or earlier messages. Its default, `"error"`, returns a 400 error. The alternative, `"drop_block"`, drops the affected blocks and lets the request continue without that reasoning; it requires the `thinking-binding-controls-2026-08-01` value in the `anthropic-beta` header.

For this product a mismatch can only mean a bug in the code, so production should stay on `"error"`. Switching to `"drop_block"` is reasonable while the offending edit is being fixed, but not as a long-term setting, since dropped blocks can raise output tokens.